**Daily brief: the GitHub token**

Daily brief, the weekday briefing quickstart built on Claude Managed Agents, reads pull requests using a GitHub fine-grained personal access token. The token needs read-only access to the repositories that the brief should cover, with two permissions: Contents: read and Pull requests: read. Its README attaches a warning to this step: "Keep it read-only: the agent runs every GitHub tool without asking."